A retirement date read from Anthropic's schedule may not describe every place a Claude model is served. Two platforms set lifecycle dates of their own, namely Amazon Bedrock and Claude Models on Google Cloud (Google managed). Two others track Anthropic: the first-party model lifecycle governs Claude Platform on AWS, and the Claude API lifecycle schedule governs Microsoft Foundry.